**Protocol design and endpoint benchmarking with the ClinicalTrials.gov connector in Claude**

The ClinicalTrials.gov connector is a remote connector that gives Claude access to the NIH/NLM registry of more than 500,000 clinical studies. One of its supported uses is called Systematic Protocol Design & Endpoint Benchmarking. In this use, a protocol writer or clinical operations team drafts a new trial by studying industry standards and the precedent studies already registered.

Endpoints, the outcome measures that a trial reports, are a natural place to begin. A writer who wants to know what is standard for a disease area at a given phase can ask Claude directly:

> What are the most common primary endpoints used in Phase 3 diabetes trials?

The question names a condition and a phase, so the benchmark reflects comparable studies. It matches the aggregate mode of the connector's `analyze_endpoints` tool, which identifies common endpoint patterns across multiple trials in a therapeutic area. The same tool has a single-trial mode that returns all endpoints for one NCT ID, the registry's identifier for a trial.

Choosing a measure settles only part of the design, because the protocol must also say when the measure is taken. Earlier studies record those measurement timeframes, and Claude can surface them:

> Analyze endpoints for completed heart failure trials - what timeframes do they use?

Here the word "completed" directs the analysis toward finished studies, and the second clause turns attention from which endpoints were used to the periods over which they were measured.

Readers who want to go further with protocol work can turn to the Clinical Trial Protocol skill for Claude. The Claude Academy tutorial on this connector lists its guide, "How to use the Clinical Trial Protocol skill with Claude", as related reading.